**Declaring an enum parameter in a Python custom tool**

To let a Python tool in the Claude Agent SDK accept only `length`, `temperature` or `weight` for `unit_type`, describe its arguments as a JSON Schema object with `properties` and a `required` list, and give the property an `"enum"` array. A name-to-type dict such as `{"latitude": float}` can't express this. The complete schema dict then goes in the third position of the `@tool` decorator, after the name and description.

```python
from claude_agent_sdk import tool

@tool("convert_units", "Convert a value from one unit to another", {"type": "object", "properties": {"unit_type": {"type": "string", "enum": ["length", "temperature", "weight"], "description": "Category of unit"}, "value": {"type": "number"}}, "required": ["unit_type", "value"]})
async def convert_units(args):
    ...
```